**Forum thread: "My abort handler for dreams returns 400 and logs the wrong token count"**

**Question.** I use dreams (the research preview memory-curation jobs in Claude Managed Agents) through the Python SDK. When an operator aborts one, my handler archives it and logs its tokens. The archive call gives me 400, and on the runs where I cancel instead, the logged totals are lower than what I see later.

**Accepted answer.** Archive accepts only a dream in a terminal state, so a `pending` or `running` dream returns 400. Cancel first: the dream moves to `canceled` immediately, and archive then succeeds.

Your totals are low because `usage` can keep changing for a few seconds after cancellation while in-flight work winds down. Poll until the numbers hold still:

```python
def counts(d):
    u = d.usage
    return (u.input_tokens, u.output_tokens,
            u.cache_read_input_tokens, u.cache_creation_input_tokens)

client.beta.dreams.cancel(dream.id)

previous = None
dream = client.beta.dreams.retrieve(dream.id)
while counts(dream) != previous:
    previous = counts(dream)
    time.sleep(10)
    dream = client.beta.dreams.retrieve(dream.id)

print(previous)
client.beta.dreams.archive(dream.id)
```

**Follow-up.** What if the handler fires twice?

**Reply.** A second cancel on a `canceled` dream and a second archive on an archived dream are both idempotent no-ops. The case to handle is a late abort: if the dream has already reached `completed` or `failed`, cancel returns 400. Such a dream is terminal, so skip the cancel and go straight to archive.